The Current Ratio and the Quick Ratio are both defined among the credit metric formulas of the 3-statement-model skill, which ships in the model-builder agent plugin of Anthropic's anthropics/financial-services repository. They share a denominator, Total Current Liabilities. The Current Ratio puts all current assets in the numerator, and the Quick Ratio removes inventory from them first.

```
Current Ratio         = Total Current Assets / Total Current Liabilities
Quick Ratio           = (Total Current Assets - Inventory) / Total Current Liabilities
```